**Am I right that the RocketReach connector for Claude only gives you email addresses, not phone numbers?**

No, phone numbers are included. One of the uses that RocketReach lists for its Claude connector is finding the right person at a company and getting both that person's email address and their phone number. The listing in the Claude marketplace describes the product as offering "Verified work emails and phones from 700M+ contacts", so the two kinds of contact detail are advertised together. In practice, you can use the connector to identify the appropriate contact at a company and pull that person's details within the same Claude conversation.